Viewers who want to see Claude Sonnet 5 at work inside actual products, on real workflows, can watch two live demos, one from Zed and one from ClickHouse. Both companies run the model in their own products and share the results they are getting. These demos form part of Anthropic's on-demand webinar titled "Production-Grade Agents on Claude Sonnet 5: Live with Zed and ClickHouse".